Running the same command that worked yesterday, Gabriel finds that his Ruby chatbot can no longer locate the weather program after he reorganized his folders. He is using the Ruby client from the Model Context Protocol (MCP) "Build an MCP client" tutorial, which takes the server script's path as its argument. Three checks cover server path problems. First, he should confirm that the path to the script is correct. Second, if a relative path isn't working, he should switch to the absolute path:

```bash
# Relative path
bundle exec ruby client.rb ./server/weather.rb

# Absolute path
bundle exec ruby client.rb /Users/username/projects/mcp-server/weather.rb
```

Third, he should verify the file's extension: `.py` for Python, `.js` for Node.js, or `.rb` for Ruby. The extension matters because the client uses `File.extname` to determine the server script type.